`uri`, `mimeType` and `text` are the JSON fields an MCP server returns when someone attaches one of its resources in Claude Code. Claude Code requests the resource by its address, the server runs the resource's function, and the reply carries the address, the MIME type (a format label) and the content:

```json
{
  "uri": "agenda://spring-workshop",
  "mimeType": "text/markdown",
  "text": "# Spring workshop, March 12\n\n- 9:00-10:00 Opening talk\n- 10:30-12:00 Design talk\n- 13:00-14:30 Planning talk\n"
}
```